The ngrok-surfaces skill, included in the Ngrok Agent Skills plugin in the Claude marketplace, explains how to apply an ngrok endpoint and Traffic Policy on whichever surface the user is actually working in. A surface here means the tool through which ngrok is used. The surfaces it covers include the agent CLI and ngrok.yml, as well as the ngrok SDKs for Go, JavaScript, Python and Rust.